**Does the order of these two `if` blocks matter?**

*Tidying the Python Linked billing refresher. I'd like the generic non-200 check first and the `invalid_grant` check after it.*

Leave the order alone. The generic branch lifts the hold, the stored mark that blocks resending, because most refusals keep the refresh token usable. `invalid_grant` means the token can't be used now, so the sample for Linked billing (Claude Platform OAuth, in beta) catches it earlier and never lifts the hold:

```python
if error_body(response).get("error") == "invalid_grant":
    save_tokens(connection_id, replace(held, hold_reason="invalid_grant"))
    raise hold_error(connection_id, "The refresh returned invalid_grant.")
if response.status_code != 200:
    save_tokens(connection_id, tokens)
    response.raise_for_status()
```

`held` is the record saved before sending, and `hold_error()` builds a `RefreshOnHoldError`. Before relinking anyone, check whether the customer's organization is suspended (keep the token, don't unlink) or whether every customer failed at once.